The ASOSpy plugin, according to its Claude marketplace listing, lets Claude find apps on the App Store and Google Play and read several kinds of data about those markets. The listing names installs and revenue estimates, top charts, keyword research, user reviews and ad data. All of this reaches Claude through the ASOSpy MCP server.